While scouting replacements for Claude Opus 4.8, the lead of a bridge-inspection analysis tool wants a current model whose out-of-the-box effort setting matches what the tool gets today. Her code has never specified one.

In the current lineup, Claude Fable 5.2 is the match. Its effort parameter, which steers how much the model thinks, defaults to `high` on the Claude API, just as it does for Claude Opus 4.8. Claude Opus 5.6, Claude Sonnet 5.6 and Claude Haiku 5.5 all default to `medium`.

The trade-off is cost. Claude Fable 5.2 has the highest base price among current models: $8 per million input tokens and $40 per million output tokens, against $5 and $25 for Claude Opus 4.8. Its adaptive thinking, in which the model decides how much to think, is always on. The context window is 1M tokens and max output is 128K tokens.